The sandbox of Claude Desktop on third-party (3P) on Windows, the VM where the agent runs code, can stay running between sessions. This matters for network drives, because shell access depends on the drive being mapped and reachable when the sandbox starts. A drive that the user maps while the sandbox is already up works with the agent's file tools, but shell commands cannot reach it until the sandbox next restarts.